**Which project tags failures are safe to resend, and do I need to check state first?**

For the Claude Admin API's project tags endpoints (beta), resend both `429` and `503` errors, each in its own way. A `429` response has a `retry-after` header: read the number of seconds in it, wait that long, and then repeat the request. After a `503`, send the request again.

You don't need to check state before repeating a `POST` that got a `503`. The change might already be in place despite the error, but a repeat leaves the same result. The caution runs the other way: if you decide not to resend, don't assume that the `503` left the project's tags unchanged.